The developer of a text-adventure game wants Claude Platform to hold each player's story between moves. He searches for a dedicated endpoint for storing conversations and sketches a client class with create, fetch and delete methods.

That design isn't needed. Message threads, a beta feature that keeps a conversation on the server for a short time, work through the Messages API. The applicable endpoint is `/v1/messages`, called with the `thread` parameter and the beta header `message-threads-2026-08-12`. The response is the usual message.

The opening move sends the full conversation, `system` and `tools` to `/v1/messages` with:

```json
"thread": {"type": "create"}
```

Each later move goes to the same endpoint with only the new messages, without `system` or `tools`, and with:

```json
"thread": {"type": "continue", "previous_message_id": "<previous id>"}
```

His fetch and delete methods would have nothing to call, because no API lists, reads or deletes a thread.